The AgentCore Runtime, in Anthropic's archived riv2025-long-horizon-coding-agent-demo, is the AWS-managed container environment that holds the Docker image and the environment variables. It is identified by a runtime ID, set as `AGENT_RUNTIME_ID` in `Makefile.local`. Each session is a separate invocation of the runtime. A session is a single agent run that builds one GitHub issue, carries a 33-character session ID and lives for up to 8 hours. AWS SSM Parameter Store tracks it at `/claude-code/session-id`.